**When Agent Skills and context management reached PHP**

Agent Skills and context management, with an option to clear thinking, became available to PHP users of Anthropic's SDK on 2025-11-24. Tool-related additions on that date were the `web_fetch_20250910` tool, documents in tool results, Computer Use v5 and advanced tool use features. Effort and autocompaction arrived too, as did support for Claude Sonnet 4.5 and Claude Opus 4.5. All of it was released as Anthropic PHP SDK 0.4.0.